**Every turn of our Claude agent writes nearly the full conversation to cache. My instinct is to start logging request bodies. Right first move?**

Make two quicker checks first. When `cache_creation_input_tokens` sits near the whole conversation size on every Claude API request, the prefix may be getting rewritten upstream of the cache breakpoint, and a payload diff finds that. Two other causes show nothing in a diff or in cache diagnostics:

1. Thinking is enabled on a model that strips thinking blocks from prior turns, so the invalidation happens on the server.
2. A single turn appends more than 20 positions, pushing the previous entry out of the 20-block lookback window. Parallel tool-call runs collapse to one position.

Rule these out from the model you use and the shape of your turns, then compare payloads.